For a gardening almanac that consults seed-company pages, the developer wants clicking and typing switched off, and leaves a friendly `"note"` field beside each setting to remind teammates why. The Claude API rejects the request with `invalid_request_error`.

Members of the browser use tool are adjusted through `configs` on the toolset entry, and that object is validated against four rules. Its keys must be member names. A member's value may contain only `enabled` and `defer_loading`, which rules out the note. All enabled members must share one `defer_loading` value. At least one member has to remain enabled.

```json
{
  "type": "browser_toolset_20260801",
  "configs": {
    "left_click": { "enabled": false },
    "type": { "enabled": false }
  }
}
```

This version passes all four, with members such as `navigate` and `read_page` still on. Disabling members also reduces the input tokens that the toolset definition adds to a request.